"Every efficiency on the tech side is capacity we can put back into people," said William Bondurant, describing a staffing problem at his crisis hotline. Adding a way to reach help, like WhatsApp or Signal, increases the number of incoming contacts, so more support specialists are needed to answer them. Bondurant, CTO of RAINN (the Rape, Abuse & Incest National Network), said the organization keeps its technology fast to scale and cost efficient, leaving room for contact agents to scale too, through solutions like Claude Code.